Prompts, files, and Claude's responses can all be visible to security software that an organization places inside the Claude Cowork virtual machine on a user's computer. The data that software sends goes to the organization's vendor, which isn't acting for Anthropic when handling it, and Anthropic neither gets nor controls that data. The software in question is the endpoint detection and response (EDR) sensor, run through the beta integration on Claude Desktop for Team and Enterprise plans.